**Designing my schema: one `thread_id` column per conversation, written once when the Claude message thread starts. Good?**

Writing it once won't work, because the value you need changes each turn. With message threads (beta) on the Claude Messages API, the create request stores the conversation, Claude's reply included, under the `id` of the response. The next request points to that `id`:

```json
"thread": {"type": "continue", "previous_message_id": "<previous response id>"}
```

That request's response has its own `id`, which is the one to use on the turn after. Threads are append-only and any given `id` can be continued just once, so always continue from the latest response. Treat the column as "latest response `id`" and overwrite it after every turn.